Suppose a team wants AWS to handle sign-in, billing and the security boundary for its Claude calls, without learning a new request format. Claude in Amazon Bedrock covers that combination. It keeps the Claude API's Messages shape and serves it on an Amazon Bedrock endpoint named `bedrock-mantle`, where the Messages API is found at the path `/anthropic/v1/messages`.